**Timeline: Copy.ai's Use of Claude, From Adoption to Plans**

Copy.ai is a go-to-market AI platform that, according to Anthropic's case study, millions of professionals use to simplify critical workflows and concentrate on strategy instead of routine tasks. Its relationship with Claude can be traced in three stages.

**Early adoption.** Co-founder Chris Lu counted the company among Claude's early users. "As early adopters of Claude, we've been significantly impressed with every version Anthropic releases," he said. He reported that each version had brought more accuracy, speed and task performance.

**At the time of the case study.** Copy.ai was using all three Claude 3 models, which Lu named as Opus, Sonnet and Haiku. Customers' publishing habits were changing in this period. Lu said the company was seeing customers move from one blog post a month to one a day, a shift he described as a massive difference in content output and potential marketing impact.

**Looking ahead.** Copy.ai hoped to enhance content workflows further by integrating advanced features into its platform, and the case study said Claude would continue to serve as the foundation of the company's AI capabilities. Chief Marketing Officer Kyle Coleman described what he hoped to see: "I envision a day where a marketer could make a note in Copy.ai, and then an AI assistant could ask, 'Would you like me to draft content for these topics?'" He expected that level of AI-driven content creation to bring marketers more efficiencies and creative possibilities.